**Removing a Managed Agents session's cost cap from code**

To drop the budget cap from a session in the Claude Managed Agents beta, send a null budget in a session update. Four SDKs assign their null value directly: `budget=None` in Python, `budget: null` in TypeScript, `budget: nil` in Ruby and `Budget = null` in C#. Java calls `.budget(Optional.empty())`, and Rust calls `.budget(Nullable::Null)`. Go needs `Budget: param.NullStruct[anthropic.BetaManagedAgentsBudgetLimitParam]()`. PHP sends the value through request options, as `requestOptions: ['extraBodyParams' => ['budget' => null]]`. On the CLI, the flag is `--budget null`. All of these express the JSON `"budget": null`.

```python
client.beta.sessions.update(session.id, budget=None)
```